"How long can we count on this model?" asks the product manager of a ski-resort trip planner. The team wants to freeze its backend through the busy winter weeks and needs to know whether Claude Opus 4.6 could disappear in the middle of that freeze.

Anthropic publishes a retirement commitment for the model: Claude Opus 4.6 will be retired no sooner than February 5, 2027, one year after its February 5, 2026 release. This date is an earliest bound, not a scheduled shutdown day. A freeze that ends before February 5, 2027 falls within the commitment, while one that runs past it does not.

Because the model's status is already Active (legacy), the team should put a move to Claude Opus 5.6, the current Opus model, on its roadmap. The model deprecations page lists lifecycle status and retirement commitments for every Claude model.